Looking up an MCP tunnel's domain is possible without touching `kubectl`. In the Claude Console, switch the sidebar's workspace picker to the workspace where the tunnel lives, which for a tunnel created by the Helm chart is the default one unless `api.wif.workspaceId` was set. Then go to `platform.claude.com/workspaces/default/resources/mcp-tunnels`, the MCP tunnels page, and open the tunnel. The domain appears on the tunnel's detail page. This feature is a research preview on Claude Platform.